# Pre-release checklist for an MCP App widget that supersedes its older copies

Use this list before shipping a TypeScript MCP App widget for Claude whose instances elect the newest copy over a `BroadcastChannel`. Each instance broadcasts an election key, and one that hears from a younger sibling marks itself superseded.

**Host connection**

- [ ] The widget connects through the `App` class of `@modelcontextprotocol/ext-apps`. It covers every kind of request the host can make and is the recommended choice for production, ahead of a minimal `postMessage` bridge written by hand.

**Key tagging, if the widget falls back to `Date.now()` while waiting for the server key**

The `keySource` tag (`"server"` or `"client"`) stops a client timestamp from being compared with a server one, and it works only if siblings can read it.

- [ ] `announce()` includes `keySource` in what it posts.
- [ ] The `born` reply to a sibling's `hello` includes it too.
- [ ] The `peers` Map value type has the field.

```ts
type KeySource = "server" | "client";
const peers = new Map<string, { orderKey: number; seq?: number; instanceId: string; keySource: KeySource }>();

function announce() {
  channel.postMessage({ type: "hello", instanceId, orderKey, seq, keySource });
  channel.postMessage({ type: "born", instanceId, orderKey, seq, keySource });
}
```

**Key caching, if the widget stores its server key in `localStorage`**

- [ ] The cache is keyed by `hostContext.toolInfo.id`.
- [ ] The code checks whether that ID is missing. Claude iOS gives `undefined` for `toolInfo.id` when it rehydrates a stored conversation, so no stable per-instance key exists, and the widget skips the cache in that case.
- [ ] Nothing in the election depends on the cache being present.